Bradley Axen, Block's Principal Data and Machine Learning Engineer, said in Anthropic's case study that the barrier for a designer to turn an idea into a working prototype used to be so high that designers often didn't try. "Now that barrier is almost entirely gone," he said. "You can say, 'Here's a web page in Figma. Let's make a functioning version,' and it does it." With codename goose, Block's agent running Claude in Databricks, designers build and test functional prototypes before sharing them.